Rendering code that expects a reference on every piece of an answer will meet pieces that have none. When `claude-opus-5-6` answers through the Claude Messages API from `search_result` blocks with citations enabled, the reply arrives as a series of text blocks. A lead-in such as "Here's what I found" comes without any `citations` field. A block that uses a search result lists its references, each with `cited_text`, `source`, `title`, `search_result_index`, `start_block_index` and `end_block_index`. Those reference objects have the type `search_result_location` and sit in the block's `citations` array.